**Fallback credit error: appended-assistant retry form is not available**

An error starting `fallback_credit_token: the appended-assistant retry form is not available` is a 400 `invalid_request_error` in Claude's fallback credit beta (`fallback-credit-2026-07-01`). The appended-assistant form is a retry that adds the refusal's partial response as an assistant message. It is ruled out when the request set `output_config.format`, or when its `tool_choice` is forced, meaning `any` or `tool`. Redeem the token by resending the original request body without the appended assistant message.